**Q: I just started with Claude Code and set up a status line script. How does the script find out which model I'm on, or which session it belongs to?**

Claude Code sends your status line script a JSON object on stdin every time it runs the script, and those basics are in it. The model arrives as `model.id` (the identifier) and `model.display_name` (the display name). Alongside them are `version` for the Claude Code version, `session_id` for the unique session identifier, `transcript_path` for the path to the conversation transcript file, and `output_style.name` for the current output style. An excerpt looks like this:

```json
{
  "session_id": "abc123...",
  "transcript_path": "/path/to/transcript.jsonl",
  "model": {
    "id": "claude-opus-5-5",
    "display_name": "Opus"
  },
  "version": "2.1.90",
  "output_style": {
    "name": "default"
  }
}
```

Whatever your script prints to stdout is what the bar displays.